Five megabytes, counted after base64 encoding, is the largest a single image can be in a Messages API call to Claude on Amazon Bedrock. The number to check is therefore the size of the encoded data. Staying under 5 MB per image is only one of the checks, because Bedrock additionally applies a lower ceiling to the total size of the request.